**`managedMcpServers` in Claude Code**

`managedMcpServers` is a managed setting in Claude Code through which an organization provides MCP (Model Context Protocol) servers to its users. The servers it supplies are HTTP or SSE servers. Every Claude Code user in the organization gets the same set, and gets it from day one. Anthropic's changelog introduced the setting under the headline "Organizations can give every Claude Code user the same MCP servers."